**Q: Per-turn effort on the Claude API: what picks out the difficult turns?**

Something on your side has to make that call. Varying effort between user turns means running routine turns at a lower setting and raising it for hard ones, and there are two ways to tell them apart.

One is the task type, where your application already knows it. For example, an app may know whether a user asked for a quick lookup or a full analysis. The other is a classifier that labels each turn. A classifier has its own cost and makes its own mistakes, and both count against the saving.

Varying effort trades capability for cost, so validate it on your eval like any other tradeoff. Use the per-message form of effort, which keeps the cached prefix where it is accepted.